Before any install of the tunnel stack is stopped, every custom connector aimed at the tunnel domain has to go. That cleanup is step one of removing an MCP tunnel in Claude Enterprise, and it belongs to an Owner or Primary Owner working in claude.ai. The place to do it is the Connectors page, reached through **Organization settings > Connectors**.